The `/lbo` command in Anthropic's financial-analysis plugin, from the anthropics/financial-services repository, gives Claude two things to do: load the skill named `lbo-model`, and build a leveraged buyout model for the specified company or deal. The instruction in the command file reads:

```markdown
Load the `lbo-model` skill and build a leveraged buyout model for the specified company or deal.
```

According to the repository's README, work product such as models is drafted for review by a qualified professional and is not investment advice.